The Claude Promotional Credit Offer Terms apply to the Claude Security launch offer, the promotional credits that Claude Enterprise organizations receive through December 31, 2026 for the beta vulnerability scanner. They cover, among other things, when credits can be forfeited and when the offer can change. Where these terms differ on this offer from the Claude Help Center article on Claude Security, the article controls.